`anthropic-version` and `x-api-key` are the two headers listed for List project collaborators in the Claude Compliance API (`GET /v1/compliance/apps/projects/{project_id}/collaborators`). `anthropic-version` is a string header, and `x-api-key` is an optional string header. Anthropic's example request for this endpoint leaves out `x-api-key` and authenticates with an `Authorization` bearer header:

```bash
-H 'anthropic-version: 2026-10-21' \
-H "Authorization: Bearer $ANTHROPIC_COMPLIANCE_API_KEY"
```